**Q: I'm estimating a sprint and have set aside time to write the attestation and token-refresh logic for calling Claude from our iOS app. How much code is that with App Attest?**

None. The Claude for Foundation Models Swift package handles it. The first time your app uses Claude on a device, the package runs the App Attest flow automatically and obtains an access token for the Claude API. When a token expires, the package requests another.

What belongs in your estimate is the package's status. It's in beta, it requires the OS 27 betas, and its APIs might change during the beta, so code written against it may need adjusting before the beta ends.